**`computer_20251124` and Claude Fable 5.2**

`computer_20251124` is the earlier computer use tool, which Claude Opus 5 accepts with its beta header. Claude Fable 5.2 returns a 400 error for this tool on every platform other than Amazon Bedrock. On those platforms, declare `computer_toolset_20260801`, the computer use toolset, in its place. The swap involves more than a renamed declaration, because the agent loop also has to be updated for the toolset.